A warehouse manager uses a chat assistant connected to an inventory server. Halfway through a stock adjustment, the server needs to know which of three shelves to update, and the developer who wrote it wonders how a running tool can get that answer without starting over.

MCP (Model Context Protocol) has a mechanism for this called elicitation. It lets a server pause in the middle of a tool call and ask the user for structured input. The client, meaning the app the manager is chatting in, renders a native form, with no iframe and no HTML involved. The manager fills it in, and the server continues from where it paused. The elicitation reference of the `build-mcp-server` skill, in Anthropic's `mcp-server-dev` plugin, notes that host support is new, so the server must first check that the client offers it.